# How to Change or Reuse the claude-quickstarts browser-use-demo

The `browser-use-demo` in Anthropic's claude-quickstarts repository is a Playwright-based demo, run in Docker, that lets Claude operate a web browser. It can be edited in place or mined for parts.

## Know the files first

- `browser.py`: the main tool, containing all browser actions
- `loop.py`: the sampling loop for API calls and response handling
- `streamlit.py`: the chat UI
- `browser_tool_utils/`: JavaScript utilities for DOM extraction, element finding and form manipulation

## Modify the demo

1. Edit `browser_use_demo/tools/browser.py` to add features or change behavior.
2. Rebuild the Docker image. A volume mount allows live Python code updates.

## Use it as a template for a new project

1. Copy `browser.py` and `browser_tool_utils/`.
2. Adapt `loop.py` to fit your API integration.
3. Build your own UI, or take `streamlit.py` as a starting point.

## Study the tool definition

The demo defines a custom tool with an explicit input schema, so the developer has full control over the tool interface. The setup looks like this:

```python
browser_tool = BrowserTool()

def to_params(self):
    return {
        "name": "browser",
        "description": BROWSER_TOOL_DESCRIPTION,
        "input_schema": BROWSER_TOOL_INPUT_SCHEMA,
    }
```

`to_params` returns the tool's name, its description and its input schema. The constants `BROWSER_TOOL_DESCRIPTION` and `BROWSER_TOOL_INPUT_SCHEMA` live in `browser.py`, and together they form a complete example from which a developer can begin writing another browser automation tool.